Page2AI is a plugin listed in the Claude marketplace. Given the URL of a public web page, it converts that page into clean Markdown meant to serve as context for a large language model (LLM). The conversion preserves the page's headings, its tables and its tab panels, and it keeps code blocks together with their language hints. Navigation is dropped from the output.